**A workspace-scoped statement fails to grant rate limit increase requests**

Picture a policy for Claude Platform on AWS that names the actions for requesting higher rate limits but points `Resource` at one workspace ARN. That statement does not grant them, because they are scoped to the account, and the working value is `Resource: "*"`. Searching the public API routes for these permissions turns up nothing, since they have none. The two actions affected are `ListAccountRateLimitIncreaseRequests` and `CreateAccountRateLimitIncreaseRequest`.